**Must an Anthropic federation rule use the `claims` map, or can I match an Entra token purely on its subject?**

You can match on the subject. The rule's `subject_prefix` field is compared with the token's subject (`sub`), and it works either together with the `claims` map or as a replacement for it. For Azure managed identities, a `subject_prefix` carrying the full 36-character object ID matches one subject only. That result comes from Microsoft Entra's format: `sub` values for these identities are canonical GUIDs of fixed length, so no other subject begins with the same complete GUID. The field itself gives no exact-match guarantee, so don't assume the same narrowing for subjects in another format when configuring Claude API federation.